**Copy everything, change one value**

Some advisor changes in Claude Managed Agents (beta) call for a round trip of the full configuration: fetch the agent, copy its entire `multiagent` block, edit the model of the advisor (the second model that the agent consults), and submit the block with nothing removed. Trimming it to the changed part would return each dropped setting to its default. This procedure applies when the retrieved block has the `coordinator` type.